While a web search call is waiting in a Claude Messages API turn, two slips in your follow-up produce distinct 400 `invalid_request_error` texts. Put anything after the `tool_result` blocks and the message includes ``was found without a corresponding `web_search_tool_result` block``. Send a `tools` array that has lost the search tool's definition and it includes ``but no `web_search` tool was provided``. Expect other names in the wording when a different server tool is the one waiting.